A law library's technology assistant is helping a third-year student who finished setting up a study plugin some time ago. The folder where settings now belong is empty, and the student dreads retyping every class and weak area.

The law-student plugin in Anthropic's claude-for-legal repository covers this case in its cold-start-interview skill. The skill looks at the old cache path:

```
~/.claude/plugins/cache/claude-for-legal/law-student/*/CLAUDE.md
```

If a populated profile exists there but not at the config path, the skill copies it forward to:

```
~/.claude/plugins/config/claude-for-legal/law-student/CLAUDE.md
```

Populated means that the file has no `[PLACEHOLDER]` markers, which signal a template that was never completed. After copying, the skill tells the user what was migrated. The assistant's advice is to run `/law-student:cold-start-interview`, since this check happens in the skill's first step.